Paying more per task in exchange for a possibly shorter wait is a trade that needs numbers first. A team running a Claude API application starts from its present cost per task, then looks up how much the option would add on top. That comparison comes ahead of any timing run and ahead of any decision to adopt. One option that always gets this treatment is fast mode, since it is a latency lever (a change aimed at cutting the wait) that carries a price.